Developers who build Claude Agent SDK applications face two recurring jobs: setting up a new project, and confirming that the code follows best practices and official documentation patterns. Anthropic covers both, for Python as well as TypeScript, with a single plugin that scaffolds projects and then verifies them. That plugin is the Agent SDK Development Plugin, found under `plugins/agent-sdk-dev` in the `claude-plugins-official` GitHub repository.